The Filevine API Connector, which gives Claude access to the Filevine API, includes two listed tools related to dates and scheduling. One is `get_deadlines_timely_calculations`, for deadline calculations. The other is `get_fv_app_Appointments`, for appointments. Both names start with `get_`, and they sit next to each other in the tool list on the Filevine plugin page in the Claude marketplace.